**`Token exchange failed` after entering OAuth values**

Marek, a systems engineer at a furniture manufacturer, keeps several OAuth clients for internal tools. He copies an ID and a secret into the settings for Claude Desktop, tries the connection, and gets this message:

```
Token exchange failed
```

His deployment is Claude Desktop on 3P connected to Claude Models on Google Cloud (Anthropic managed), the Claude API that Anthropic operates and Google Cloud bills. It uses in-app Google sign-in, where users sign in through their browser by way of an OAuth client. That method needs Claude Desktop 19.28495.1 or later.

For this error, the thing to check is the pairing: the configured OAuth client secret must belong to the configured OAuth client ID. Marek compares both values against one single client, and replaces the secret if it came from a different one.